**Security Review Notes: MCP Tunnel Stack on Docker Compose**

*Subject:* the reference Compose deployment of MCP tunnels on Claude Platform, currently in research preview, using programmatic access.

**Ownership.** The layout is offered as one reference approach, and fitting it to our security requirements falls to us as operators. It runs hardened containers on a single host. Availability comes from replicating the configuration across several hosts.

**Container controls.** Images for `setup`, `cloudflared` and `mcp-proxy` are pinned by SHA-256 digest. Each of the three sets `user: "65532:65532"`, `read_only: true`, `cap_drop: [ALL]` and `security_opt: no-new-privileges:true`.

**Finding: the optional test service is different.** The sample Python MCP server (built with `MCPServer("hello-server")`, serving streamable HTTP on port 9000) is appended like this:

```yaml
hello-mcp:
  image: python:3.13-slim
  working_dir: /app
  volumes:
    - ./hello_server.py:/app/hello_server.py:ro
  command: sh -c "pip install --quiet mcp && python hello_server.py"
  restart: unless-stopped
```

It uses an image tag with no digest and has none of the four hardening settings. It is meant for testing when no MCP server is available.

**Network and host.** Required outbound paths are `api.anthropic.com` on 443 TCP and the tunnel edge on 7844 TCP and UDP. The MCP servers listed under the proxy's `routes` must be reachable from the host. Docker and Docker Compose are prerequisites, and `openssl` 1.1.1 or later is needed only for the manual flow.

**Certificate lifecycle.** Repeating `setup init` reuses the tunnel ID and CA kept in `data/`. Only an empty `data/` or a changed `TUNNEL_ID` triggers generation and registration of a new CA. Two certificates can be active at most, so a rebuild procedure should revoke one in the Claude Console first whenever both slots are occupied.